**How do I cap the number of API calls my Go tool runner makes? I'm worried about it looping forever.**

Set `MaxIterations` in `anthropic.BetaToolRunnerParams` when you create the runner. The tool runner in the Anthropic Go SDK is the helper that sends messages to Claude, executes the tools Claude asks for and repeats, and `MaxIterations` puts a ceiling on how many API calls that loop can make:

```go
runner := client.Beta.Messages.NewToolRunner(tools, anthropic.BetaToolRunnerParams{
	// ...
	MaxIterations: 10, // stop after 10 API calls
})
```

If you leave the field out, its value is 0, and 0 means unlimited. The runner then keeps going until the model's stop reason ends the loop. You only get protection against a runaway loop when you set a limit yourself.